**Entra ID SSO/SCIM email mismatch: which Claude plans it affects**

The Microsoft Entra ID SSO/SCIM email mismatch is an access problem in which SCIM provisioning sends Claude an email from one Entra attribute while the single sign-on (SSO) login sends it from another. It applies to two kinds of organization: those on Claude Enterprise plans and Console organizations, in both cases when SCIM provisioning is in use. Team plans are outside its scope, since SCIM provisioning is not available on a Team plan.